**Q: I assumed that asking for a start-of-week briefing would run business-pulse directly, the same as asking for a Friday recap. Is that right?**

Not quite. In Anthropic's small-business plugin, a start-of-week briefing routes to /monday-brief, and /monday-brief runs business-pulse as its first link. You still get the pulse, but as the opening step of that briefing. The business-pulse skill is triggered directly when an owner asks how the business is doing, or wants a snapshot, a daily brief or a Friday recap. Looser phrases such as "what am I missing" or "catch me up on the business" trigger it as well.